A check that Tomás wrote for his team's Terraform module never matches. He expected a workspace that allows inference in every geography to report the plain string "unrestricted", and his comparison keeps coming out false.

The cause is the attribute's type. In the `anthropic_beta_workspace` data source of the Anthropic Terraform provider, `data_residency.allowed_inference_geos` is a List of String that holds the permitted inference geo values. The API value "unrestricted" means that all geos are allowed, and Terraform represents it as the one-element list `["unrestricted"]`. Tomás needs to look for the value inside the list instead of comparing the attribute with a bare string.

```hcl
data "anthropic_beta_workspace" "team" {
  workspace_id = var.workspace_id
}

output "all_geos_allowed" {
  value = contains(data.anthropic_beta_workspace.team.data_residency.allowed_inference_geos, "unrestricted")
}
```